**A tool that can't find the browser**

Jamal's accessibility checks use a command-line tool that launches a Chrome browser, and that tool isn't Playwright. In Claude Code cloud sessions it once failed to locate a browser, so he wrote a setup step that searched for the executable and passed its location along.

Cloud sessions come with a built-in Chromium, and Claude Code 2.1.318 (November 4, 2026) added the usual Chrome names to those sessions so that tools other than Playwright can find it. There are two ways in: the `google-chrome` name and `CHROME_PATH`.

If Jamal's tool looks for `google-chrome` or reads `CHROME_PATH`, it can reach the built-in Chromium without his search step. He can check both inside a cloud session:

```bash
echo "$CHROME_PATH"
command -v google-chrome
```

The browser behind these names is Chromium, even though the names are Chrome's.